When reading the Claude Compliance API Activity Feed, expect two labels on memory activities from Anthropic's bulk migration off the legacy memory experience. Those recorded before the September 28, 2026 change showed the memory's owner as a `user_actor`, and they stayed that way because nothing was relabeled. Those recorded afterward carried a `system_actor` with `service` set to `memory-migration`.